A science journalist is compiling a list of organizations that try to automate parts of biology research, and she wants one that is not a venture-backed startup. She also needs to know which AI model sits underneath its tools.

FutureHouse fits her list. It is a small nonprofit based in North America that works on advancing research automation in the life sciences. Anthropic's customer case study describes it as building on the Claude Platform and using Claude to run an ecosystem of AI agents. These agents are meant to help scientists find their way through complex literature, generate hypotheses and speed up biological discovery. For her entry, the journalist can record the organization type (nonprofit), the size (small), the region (North America) and the product it uses (Claude Platform).